**Three kinds of request compared: how the written-consent skill treats each**

The written-consent skill in the corporate-legal plugin (Anthropic's anthropics/claude-for-legal repository) drafts unanimous written consents, which are board or committee approvals given without a meeting. Its handling depends on the type of action and on the signing timeline.

| Request | Treatment |
|---|---|
| Routine action | Normal flow |
| Major one-off, no same-day signature request | Normal flow, flagged "Outside counsel review recommended", no hard stop |
| Major one-off plus an irreversibility signal | The "Major action + urgency = stop" gate triggers |

Routine actions are what the skill was designed for. Officer appointments, equity grants, annual authorizations and standard contract approvals fit when a direct precedent sits in the user's repository or seed documents, and the skill adapts the closest prior consent into a clean draft.

Major one-offs fall under the scope warning, which calls outside counsel review prudent whatever the skill produces. The warning lists M&A transactions (asset purchases, stock purchases, mergers, investments), financing rounds, equity issuances to new investors, change-of-control provisions, dissolution or winding down, material real estate transactions, and any action that later due diligence will scrutinize. The automatic flag on these actions does not block the user. It prompts thought about whether a precedent-adapted draft is enough.

The third row needs two conditions at once. The action must be a major one-off: M&A, financing, dissolution, capital structure change, change-of-control provision, a director election tied to a financing or M&A, a material real estate transaction, or anything that will appear in a future financing or M&A data room. The request must also carry an irreversibility signal, meaning phrasing that commits the consent to signature on the same turn, such as "send for DocuSign" or "sign today".